Subtracting the whole Mythos family (Claude Mythos 5.2, Mythos 5.1, Mythos 5 and Mythos Preview) from the 18 models that the Claude API lists for keep-tail compaction leaves three Fable, six Opus, four Sonnet and one Haiku model. Keep-tail compaction, a Messages API beta, summarizes the older part of a conversation so that the application can resend the recent part unchanged. The resulting 14-model set is precisely what Claude Platform on AWS offers for the feature.